**Writing the Pull Request Description for an `anthropic` 0.x to 1.x Bump (Python)**

Reviewers move faster when the description of an SDK upgrade answers their questions up front. Here is a model description for a project that calls the Claude API through the `anthropic` Python package.

> **Summary.** Moves `anthropic` from 0.x to 1.x.
>
> **What 1.x changes.** Three things: parts of the SDK that had been deprecated for a long time are gone, HTTP now goes through `httpx2` instead of `httpx`, and the lowest supported Python is 3.10.
>
> **What reviewers should expect.** Mostly mechanical edits. The 1.x release was designed as a short step from the final 0.x release. It restructured no method, so the diff introduces no new calling pattern.
>
> **How the target was chosen.** `pip index versions anthropic` showed that 1.x is published, so the requirement can be installed. The pin uses the newest 1.x in that list.
>
> **Files touched besides code.** `pyproject.toml` and `uv.lock`.
>
> **How coverage was checked.** I searched for affected call sites, installed 1.x, ran `pyright`, and compared its errors with my list.

Two parts vary by project. The list of non-code files depends on the tooling: it may instead include `requirements*.txt`, `setup.py` or `setup.cfg`, `Pipfile`, or `poetry.lock`. Manifests and lockfiles at the project root belong to the upgrade whenever code beneath them does.

The checker may be `mypy` in place of `pyright`. Either way, run it with 1.x installed, and describe it as a cross-check: it flags nearly all required edits, not every one.